**I run a small Claude Code plugin marketplace, and I'd love it if Claude Code nudged people toward a plugin when their project is a good fit for it. I added something for that, but nobody sees any suggestion. What am I missing?**

Two pieces are needed, and only one is in your hands. As the marketplace owner, you add a `relevance` block to the plugin's entry in `marketplace.json`, containing the signals that identify a matching project. That block lets Claude Code suggest the plugin when a project matches.

The second piece belongs to an admin. Users see the suggestions only when an admin lists your marketplace in `pluginSuggestionMarketplaces`. If your `relevance` block is in place and nothing appears, ask the admin whether your marketplace is on that list.